**`"thread": {"type": "create"}` as the recovery request**

`"thread": {"type": "create"}` starts a message thread (Claude API, beta), and it also restores one after a `thread_not_found` 404. First remove `cache_control` breakpoints from earlier messages in your saved copy. Then send the entire copy with `system` and any `tools`, leaving out a response that stopped with `schema_enforcement_failed`. Finally, continue from the `id` that comes back.

```python
replay = client.beta.messages.create(
    model="claude-opus-5-6",
    max_tokens=1024,
    cache_control={"type": "ephemeral"},
    system="You are a support agent for Acme. Keep replies short.",
    messages=history,  # full cleaned copy, including the new messages
    thread={"type": "create"},
    betas=["message-threads-2026-08-12"],
)
# Next turn: thread={"type": "continue", "previous_message_id": replay.id}
```

The example uses the Python SDK.